**Linking GitHub for Claude Tag: one of our orgs says "Not linked," the other isn't in the table at all. What do I do with each?**

Both fixes start on the **Organization settings > Git providers** page. For the organization whose row reads **Not linked**, select the **Link** button next to it. For the one that isn't listed, click **Add organization** beside the **GitHub** heading and complete the Claude GitHub App install on github.com. You're then returned to the Git providers page, where the organization's row shows **Connected**. An organization can also be missing because GitHub single sign-on (SSO) hides it. In that case a note under the table counts the hidden organizations, and you authorize the Claude app for them on GitHub.